Suppose a shell already exports `ANTHROPIC_API_KEY`, but one particular command of the Claude Platform `ant` CLI needs to run with another API key. Editing the shell's startup file is unnecessary, because the CLI accepts a key piped to the command and applies it to that run alone. The flag that enables this one-time override is `--api-key-stdin`.